**How a Claude SDK tool runner loop comes to an end: Python, Ruby and TypeScript**

A tool runner (beta) repeats a cycle of API call, tool execution and result return. The cycle can finish on its own, reach a limit, or be interrupted by your code, and the last two have language-specific catches.

**On its own.** Iteration ends when Claude stops calling tools. If you have nothing to do between turns, most SDKs offer a one-shot variant, called `runner.until_done()`, `runner.runUntilDone()` or `RunToCompletion()` according to the SDK.

**At a limit.** `max_iterations` bounds the loop. Ruby has an exception that concerns take-overs, where your code answers a turn's tool calls in place of the runner. `runner.feed_messages(...)` inside `each_message` keeps the function from running, but those turns aren't counted, so maintain a counter of your own.

**By leaving, in Python.** `break` prevents the function from running and leaves the call pending, so close the runner first:

```python
for message in runner:
    if must_stop(message):  # application code
        runner.close()
        break
```

`runner.append_messages(message, tool_results)` is no substitute, because the function runs after it. To refuse one call and carry on in Python, gate inside the tool function and return a "user declined" result.

**Refusing without leaving, in TypeScript.** A take-over denies the calls while the loop continues:

```typescript
runner.pushMessages({ role: "assistant", content: message.content },
                    { role: "user", content: toolResults })
```

`toolResults` needs one `tool_result` for each call. With the assistant turn alone, the tools run. Limit the number of turns here as well.